Porting a Claude Managed Agents (beta) permission handler between SDK languages involves renaming fields. In C# and Go, the outcome of a check is `EvaluatedPermission`, the deciding policy object is `Evaluation`, its reason is `ReasonCode`, the error flag on a tool result is `IsError`, the policy setting is `PermissionPolicy`, and per-tool overrides go in `Configs`. Java and PHP use `evaluatedPermission`, `reasonCode`, `isError`, and `permissionPolicy`. These correspond to the API names `evaluated_permission`, `evaluation`, `reason_code`, `is_error`, `permission_policy`, and `configs`.